**Scan schedule activity types in the Compliance API**

`claude_code_security_scan_schedule_updated` appears in the results of `GET /v1/compliance/activities` when a recurring scan schedule is set or replaced for a Claude Code Security project, so it covers a newly set schedule as well as a replacement. Its counterpart, `claude_code_security_scan_schedule_deleted`, appears when a project's recurring scan schedule is deleted. Either name works as a value of the `activity_types[]` query parameter.

```
GET /v1/compliance/activities?activity_types[]=claude_code_security_scan_schedule_deleted
```